**Q: I have a pile of prompts and tool descriptions that I wrote for older models. Does Claude Code have anything that checks them for dated patterns?**

It does. Claude Code 2.1.221 added a subcommand named `prompt-audit` to the `claude-api` skill. Its purpose is auditing text for patterns that were written for older models, and it covers both kinds of text that you mention: prompts and tool descriptions. Look for `prompt-audit` under the `claude-api` skill, since it was added as a subcommand of that skill.